**Reading one post a day instead of three channels**

Some Slack channels matter to your work only a few times a month. Instead of skimming, say, #product-announce, #eng-announce and #design-announce yourself, you can read at most one post a day in your own channel. To get that, ask Claude Tag to watch those channels, in a message beginning `@Claude watch`. Specify the channels and also the topic you care about, such as the billing migration, so the digest stays useful. Tell Claude to post nothing on days without relevant news, so your channel stays easy to read.